**The one-year limit on `refresh_token`**

`refresh_token` in Claude Platform OAuth (beta) lasts up to 1 year, and the count starts at the authorization code exchange. A refresh doesn't extend it, so a token returned by a later refresh is bound by the same limit. The documented lifetimes are secondary to the response: where it includes `refresh_token_expires_in` or `expires_in`, the app reads the lifetime from that field.